Two old habits live in the code of a real estate listing writer built for Claude Opus 4.1. It ends each request with a few words already written in Claude's voice, to force the opening line, and it sets `temperature` to its default value just to be explicit.

Both habits break on Claude Opus 5.6. Ending a request with a started assistant turn is called prefill, and Claude Opus 5.6 answers it with a 400 error, a breaking change from Claude Opus 4.5 and Opus 4.1. Structured outputs, which shape the reply to a schema, or system prompt instructions take its place.

The sampling parameters `temperature`, `top_p` and `top_k` can also return a 400 error, even at default values. That change affects code coming from Claude Opus 4.6, 4.5 and 4.1. Omit all three, and describe the desired tone and variety of the listings in the prompt.